The "[Retiring] Intuit QuickBooks" connector in the Claude marketplace comes with instructions for people who want to keep using QuickBooks in Claude once it retires. They are told to connect Intuit QuickBooks, or Intuit Accountant Suite [Beta] if they are accountants. After that, they move their automations and skills over and disconnect the retiring connector.